# Raw video and raw audio from Zoom, compared

The Zoom Meeting SDK for Windows can deliver raw video and raw audio, and the two are described to ffplay and ffmpeg with different flags. The commands and definitions here come from the `zoom-meeting-sdk-windows` skill in the partner-built Zoom plugin (anthropics/knowledge-work-plugins).

| | Raw video (YUV) | Raw audio (PCM) |
|---|---|---|
| Example file | `output.yuv` | `audio.pcm` |
| Value of `-f` | `rawvideo`: raw video input, no container | `s16le`: signed 16-bit little-endian PCM |
| Second flag | `-video_size WxH`: frame dimensions, such as 1280x720 | `-ar 32000`: sample rate |
| Third flag | `-pixel_format yuv420p`: I420/YUV420 planar format | `-ac 1`: mono |

Each kind of file needs three flags, and `-f` is the only flag that they share. For video, the other two state how large a frame is and which pixel format it uses. For audio, they state the sample rate and whether the sound is mono or stereo. According to the skill, Zoom uses a 32kHz sample rate, which explains the value 32000. Stereo audio is declared with `-ac 2`.

Playback of video, at the example size of 1280x720:

```cmd
ffplay -video_size 1280x720 -pixel_format yuv420p -f rawvideo output.yuv
```

Playback of audio:

```cmd
ffplay -f s16le -ar 32000 -ac 1 audio.pcm
```

Turning the audio into a WAV file keeps those three audio flags, switches to ffmpeg and names the input with `-i`:

```cmd
ffmpeg -f s16le -ar 32000 -ac 1 -i audio.pcm output.wav
```